**Organizing local files with Cowork**

Cowork lets Claude organize files on your computer: it can create folders, move or copy documents into them, and save new files. After onboarding a vendor and generating its MSA (Master Service Agreement), a prompt like this gathers the material in one place:

> "Create a folder called Meridian-Solutions in ~/Documents/Vendors and move the MSA there. Also save a copy of their contact details as a text file."